**Three separate approvals for a TRES match, fiat change and ERP sync**

A request such as "sync to QBO", meaning QuickBooks Online, comes before the user has seen which transaction and which invoice or bill will actually be paired. For that reason it does not count as permission to sync. Changing the transaction's fiat value and pushing the entry to the ERP each require an explicit yes of their own, while the yes given to "Apply these changes to {orgName}?" covers only the match itself. The TRES Finance plugin for Claude Code sets these gates for Claude in its `tres-invoice-bill-matching` skill.